# Troubleshooting after an update to Claude Code 2.1.347

Each entry starts from a symptom and traces it to a change in version 2.1.347 of Anthropic's Claude Code.

**A request gives up while waiting for its first response.** On custom base URLs, gateways, Bedrock, Vertex and Foundry, that wait now ends at 5 minutes, where it used to end at 5 to 6. Raise `CLAUDE_STREAM_IDLE_TIMEOUT_MS` to wait longer.

**Optional API features have switched off.** After an unexplained 400 error behind a gateway or on Bedrock, Vertex or Foundry, Claude Code retries once and then turns those features off until `/clear`.

**A proxy rejects a header.** Requests on Bedrock, Google Cloud and the Claude apps gateway carry one more beta header. Let it through the proxy, or drop all beta headers:

```
CLAUDE_CODE_DISABLE_EXPERIMENTAL_BETAS=1
```

**Bazel rebuilds as you and Claude take turns.** Claude's `PATH` changed for the release's new `rm` check. For Bazel 8 or earlier, put `--action_env=PATH=<your PATH>` and `--host_action_env=PATH=<your PATH>` in Bazel's config.

**Instructions from `~/.claude` are missing.** They no longer load when `CLAUDE_CONFIG_DIR` is set, which is a breaking change. Add `@~/.claude/CLAUDE.md` to that directory's `CLAUDE.md`, and link its `rules` to `~/.claude/rules`.

**A self-hosted runner isn't polling.** Read `connected` and `last_error` in `GET /healthz`, two additions that show the reason. On Linux, low memory now produces a log warning and has two `/metrics` gauges. If a secret needs replacing, the orchestrator picks up a new one from `--environment-secret-file` without a restart.